Placing a Zoom device in a group, and reading ZDM group info, are each listed with an `:admin` scope and a `:master` scope in the granular OAuth scopes reference of the Zoom plugin for Claude. Changing a device association has a single `:admin` scope. The names are:

```
device:write:group:admin                    assign a device to a group
device:write:group:master                   assign a device to a group
device:read:list_groups:admin               get ZDM group info
device:read:list_groups:master              get ZDM group info
device:update:zdm_device_assignment:admin   change device association
```